`GOOGLE_APPLICATION_CREDENTIALS` takes the path of a service account key file, and the SDK client for Claude Models on Google Cloud (Anthropic managed) can then authenticate with that file. The variable belongs to Google's Application Default Credentials (ADC). It's the one to use because the client defines no environment variable of its own for the credential.

```bash
export GOOGLE_APPLICATION_CREDENTIALS=/path/to/key.json
```

A token provider or Google credentials object passed at client creation takes precedence over ADC.